The estate-and-tax-brief skill in Anthropic's Claude for Financial Advisors plugin has a fallback for two situations: no custodian connector is live, or the custodian does not report an account's beneficiaries. In either case Claude is told to take that account's titling and beneficiaries from the portfolio platform, the alts (alternative investments) platform, the estate platform's balance sheet, or the advisor. Every value is attributed to whichever of these returned it. A value that stands in for the custodian is reported as that platform's own and never as the custodian's record.